The payroll team's lead developer, Amara, wrote up how their twenty-year-old billing system numbers its invoices and saved the notes as a Claude Code skill. The notes help Claude when it edits billing code, but teammates see the entry in the slash menu, run it, and wonder what it was supposed to do.

This is background knowledge rather than an action, which is what `user-invocable: false` is for. The field belongs in the `SKILL.md` frontmatter and defaults to `true`. Set to `false`, it leaves Claude as the only one who can invoke the skill: Claude Code hides it from the `/` menu and doesn't run it even if someone types `/billing-history` in full.

```yaml
---
name: billing-history
description: How the legacy billing system numbers invoices
user-invocable: false
---
```